# Worked Example: Learning Orbital Mechanics with Claude's Inline Visuals

A student knows that a planet moves fast near the sun and slowly far from it, but cannot see why. This session uses Claude's inline visuals, which are diagrams or interactive pieces built inside a chat answer.

**Opening message.** The student attaches nothing, since the prompt alone supplies the context. They state what they know, which tells Claude where not to begin, and ask why the planet can't go fast the whole time, which tells Claude what to build around. They request an "interactive, dynamic visualization."

**First visual.** Claude returns three linked views controlled by one slider. As the student drags it, the speed-distance trade-off plays out in all three views together. Buttons for angular momentum, escape velocity and changing orbits sit at the bottom.

**Going deeper.** Each button sends a follow-up prompt. The student clicks one, asking why the planet sweeps equal areas in equal times. A second visual on that narrower question streams in below. The first one stays, and the student scrolls between them.

**Changing one input.** The student then types:

> Would this same speed-distance trade-off work for a comet with a really eccentric orbit? Rebuild the same visual with that orbit instead and show me what changes.

Claude redraws the same three panels with the comet's orbit, so the student sees what holds and what shifts.

**Wrapping up.** Finally the student asks Claude to write up what clicked and receives a paragraph to edit into their notes.